**Decision guide: what to reuse from the Claude Cookbook RAG guide's recorded run**

The Claude Cookbook guide "Retrieval augmented generation" (July 2, 2024) includes Python code along with saved output. The saved output is tied to particular models and to the documentation of its time, which affects how it can be reused.

**If you want a baseline for the Level 3 pipeline** (summary indexing plus re-ranking with Claude), rerun the retrieval evaluation:

```python
avg_precision, avg_recall, avg_mrr, f1, precisions, recalls, mrrs = evaluate_retrieval(
    retrieve_advanced, eval_data, level_three_db
)
```

Here `retrieve_advanced` is the guide's Level 3 retrieval function, `eval_data` holds the questions, and `level_three_db` is the summary-indexed vector database. Over 100 items the recorded run ended with average precision 0.4367, average recall 0.6933 and average Mean Reciprocal Rank 0.8650. Claude 3 Haiku handled generation and Claude 3.5 Sonnet judged, so expect other absolute values on current models.

**If you want product facts from the graded answers,** read them as statements from the Claude documentation of that period:

- *Embeddings.* Anthropic's recommended embeddings provider was Voyage AI. Its offerings included customized models for specific domains, such as finance and healthcare, and bespoke fine-tuned models for individual customers. The guide itself uses Voyage AI embeddings through the `voyageai` library.
- *Claude for Sheets or chained prompts.* Claude for Sheets had two advantages: parallel prompt testing across evaluation suites, and a better fit for office tasks such as survey analysis and data processing.